**Will one landlord's files turn up in another's job?**

A property-management tool produces a yearly expense summary for each landlord. To keep jobs apart, the developer's code builds a new sandbox configuration for every report, and the account now holds hundreds of identical ones.

That workaround is unnecessary in Claude Managed Agents (beta). An environment is a sandbox configuration that is created once and then referenced by ID whenever a session starts. Many sessions can share the same environment, yet each session receives its own isolated sandbox, a fresh Linux container. Sharing the configuration does not mean sharing the container.

The developer can keep a single environment and pass its ID as a string in `environment_id`. With the Python SDK, where `agent` and `environment` were created earlier:

```python
session = client.beta.sessions.create(
    agent=agent.id,
    environment_id=environment.id,
)
```

Each landlord's report then runs as a separate session.